**What is a single element of `data` in a Usage and Cost Analytics API response? Still a time bucket?**

It's a row now. In the legacy Usage and Cost API, `data` listed time buckets oldest first, and each bucket had a `results` list whose entries mixed dimensions and metrics side by side. The beta Analytics API returns rows ranked by `order_by`. Each row has its own `starting_at` and `ending_at`, a `group` object holding the dimensions, and a `usage` or `cost` object holding the metrics, depending on the endpoint.

Two assumptions in old parsers break. Position in the list no longer implies chronological order, because ranking follows `order_by`. Empty periods also disappear: legacy responses included empty buckets, but a combination with no usage or cost gets no row. In the Python SDK, you read fields such as `row.group.model` and `row.usage.total_tokens`.